**Q: We need someone to sign off before the agent makes certain tool calls. I was planning to use the `auto` policy in Claude Managed Agents, since it escalates to a human. Will that cover us?**

A: No, `auto` is not a human checkpoint. Claude Managed Agents has three permission policy types: `always_allow`, `always_ask` and `auto`. Under `auto`, the server evaluates each call and then runs it, denies it, or pauses for approval, so a call can run without a person seeing it. The guidance in Anthropic's launch-your-agent skill is to keep `always_ask` on anything a person must review. A per-tool entry for that looks like this:

```json
{"name": "bash", "permission_policy": {"type": "always_ask"}}
```